Callers to a self-storage company's phone line hear answers from Claude Haiku 5.5 (`claude-haiku-5-5`) read aloud by a speech engine. Someone asks when the gate closes and hangs up before the friendly, detailed reply ends. The developer's stopgap is to play only the first 200 characters, which sometimes drops the actual closing time.

Current Claude models, Claude Haiku 5.5 among them, give engaging responses, which suit applications that need rich, human-like interactions. A quick phone lookup needs something shorter, and the way to get it is prompt engineering: wording the prompt so that it guides the model toward the wanted length. The developer removes the character cut and adds an instruction such as this one to the prompt:

```text
Your reply will be read aloud on a phone call. Give the answer first, in one or two short sentences.
```